**What a new turn writes and reads in a segmented Claude cache**

When a user sends another message to a Claude Messages API application that caches tools, instructions, documents and conversation at four prompt caching breakpoints, only a short stretch is new: Claude's last reply and the fresh user message. If nothing else changed and the fourth breakpoint moved to that final message, the stretch is cached and counted in `cache_creation_input_tokens`. The tools, instructions, documents and earlier conversation come from the cache and are totaled in `cache_read_input_tokens`. Almost no tokens follow the last breakpoint, so `input_tokens` is near 0.